**Q: Is there anything in the Claude marketplace for people who build Looker Studio reports?**

Yes. The Claude marketplace lists a plugin called Data Studio Skills - Automations.app, which is meant for building and auditing dashboards in Google Data Studio, the product formerly named Looker Studio. According to its listing, the plugin's skills cover GA4, Search Console, Google Sheets and BigQuery, along with calculated fields, blends, filters and secure report sharing. The included skills each take one kind of task, such as `data-studio-dashboard-brief` for planning a dashboard or `data-studio-blend-and-join` for diagnosing blends. Both new dashboards and audits of existing ones fall within its stated purpose.